Renaming a component across forty files, a junior developer typed every path in full and approved each edit one at a time. She also worried that the conversation would grow too long to finish the job.

Claude Code 0.2.47 (April 2, 2025) brought three relevant features. Pressing Tab auto-completed file and folder names. Pressing Shift + Tab toggled auto-accept for file edits, which suited the repetitive rename. Automatic conversation compaction allowed infinite conversation length and could be toggled with `/config`.

Her remaining concern was stopping Claude if an auto-accepted change looked wrong. Version 0.2.70 (April 17, 2025) answered that: pressing ESC once immediately interrupted Claude in Auto-accept mode. She turned auto-accept on for the rename and kept ESC ready.